**Why summed Claude Code sessions are still reliable**

Adding daily distinct counts together can double-count anything that appears on several days. Claude Code sessions avoid that problem in practice, because a single session essentially never crosses from one UTC day into the next. For that reason, date-range results and aggregated rows sum the per-day session counts and still arrive at what is effectively the true distinct total. The field, which may also be null, is `claude_code_metrics.core_metrics.distinct_session_count` in the Claude API's beta List User Activity endpoint (`GET /v1/organizations/analytics/users`), available to Claude Enterprise organizations with a `read:analytics` key.